To trim the monthly bill of a recipe assistant, a developer planned to stop showing Claude's reasoning to users. Fewer words returned, she figured, would mean fewer tokens charged.

That change saves nothing on the Claude API. Thinking, Claude's reasoning before it answers, has a `display` setting that governs how much of the reasoning is visible, and the bill is the same for every `display` value. The tokens Claude uses to think are billed as output tokens whether the response shows them or hides them, and `usage.output_tokens` includes the full thinking either way.

She can pick `display` for how the app should look. For cost, other controls apply: a lower effort level makes Claude think less often and for less time, prompt caching bills earlier turns at the cache read rate, and `max_tokens` limits thinking and text together on each request.